**Sandbox mode in Claude Code**

Sandbox mode is one of the security features built into Claude Code. It lets Bash commands run in a sandboxed environment, and that environment restricts two things: filesystem access and network access. It sits alongside Claude Code's other built-in protections, which include the permissions system, the approval check for critical-path removals, and web search summarization.